`targets.retrieve`, under `client.beta.organization.claude_tag.bundles` in the Python SDK, fetches a single Bundle target, which records a Claude Tag Bundle attached to a Slack channel or workspace. The call takes the target's own ID and its Bundle's ID. The Claude Tag API is in beta and available to Claude Enterprise organizations only.

```python
client = anthropic.Anthropic()

target = client.beta.organization.claude_tag.bundles.targets.retrieve(
    "btgt_011CZkZpBv9yQd6wKhAr8MnU1CZkZwPd5fSj8tMxUr3ZcH",
    bundle_id="capp_011CZkZjLP1cWxj5EtMmdgbq",
)

print(target.type)
```